**Finding the breaking request when no diagnosis header arrives**

The `anthropic-thinking-prefix-mismatch` response header is unpublished and may be missing, so an application needs its own way to spot the Claude API request where edited history invalidated thinking blocks. On models with preserved thinking, such as Claude Haiku 5.5, only the bound content matters. Hash `messages` up to each replayed thinking block, hash `tools` keyed by name, hash `system` in canonical form, and log the values per request. Comparing them across turns exposes the change, and together they form the client-side digest.